Sketched on a whiteboard at a youth soccer league are the parts of an agent that books practice fields on city websites: something to move the browser, a cycle that passes Claude's calls and their results back and forth, and safety checks. The volunteer coding it in TypeScript would like to build fewer of them.

The SDK toolsets for browser and computer use divide that work. The Python and TypeScript SDKs include a browser toolset class, in beta, for the browser use tool (`browser_toolset_20260801`). You supply a driver, the part that controls the browser. The SDK runs the loop and the checks you configure.

The volunteer has two routes to a driver: start from a partner's, or write one in Python or TypeScript. In both cases the loop comes off the whiteboard, and the checks become something to configure.